**The `messages` array must be append-only on Claude Fable 5.2**

The `messages` array holds the conversation history in a Messages API request. When your code assembles it, edits to earlier turns invalidate the thinking blocks that come after the changed content. Sending an invalid block back to Claude Fable 5.2 produces a 400 error, or the API drops it if `prefix_mismatch_behavior` is `"drop_block"`. Test such code against `claude-fable-5-2`, resolve each `prefix_binding_mismatch` entry that the test surfaces, and only ever add to the end of the history.